`deployment_id` is a string field on the agent deployment activities that the Claude API returns from `GET /v1/compliance/activities`, its compliance activity feed. It identifies the agent deployment that the activity affected, and its values look like "depl_01HX...". The field is required on every activity whose type starts with `platform_agent_deployment_`, whether the deployment was created, updated, archived, deleted, paused, unpaused or run. An excerpt of such an activity, with the other fields omitted:

```json
{
  "type": "platform_agent_deployment_updated",
  "deployment_id": "depl_01HX..."
}
```